Asking for something and getting it back in MCP

Whenever one side of a Model Context Protocol (MCP) connection sends a request, it expects a result in return. Listing prompts works like this, with List Prompts Request matched by List Prompts Result, and so does reading a resource. This pairing always holds for such messages, which distinguishes them from one-way notifications. MCP's name for the paired category is request-result messages.